**`ttlMs: 300000` on a `tools/list` response**

`ttlMs: 300000` is the example time-to-live that the Model Context Protocol (MCP) proposal SEP-2549 (created 2026-04-09, Final) uses to illustrate caching. The server answers `tools/list` with:

```
{ tools: [...], ttlMs: 300000 }
```

The unit is milliseconds, so the client caches the response as fresh for 5 minutes. When it needs the tool list 2 minutes later, it uses the cached copy. Once the TTL has expired and the list is needed again, the cache is stale and the client calls `tools/list` anew. The SEP is preserved as a record of the accepted design.